# Support thread: late results ignored on Claude Haiku 5.5

**Question.** Our chat app uses async tools on the Claude API with Claude Haiku 5.5. A custom `generate_invoice_batch` tool gets a running result, Claude ends its turn, and we wait for the job. When the user types something around the time the job finishes, we bundle the late result with their text. Sometimes the reply skips the result. Once, the tool was called a second time. What should we change?

**Answer.** Bundling is the general pattern: when the user writes while you wait after `end_turn` and a result is ready, the `tool_result` blocks go first, in whatever order you like among themselves, and the user's text goes after them in the same message.

Claude Haiku 5.5 is the exception. It disregards a late result more often when the user's text shares the message. For this model, split the delivery:

1. Send a request whose new `user` message carries the ready result without the user's text.
2. Receive Claude's response.
3. Send the user's text in the next request.

The split applies only when a result is ready. If the job is still working when the user writes, pass the user's message along as you normally would. The call remains running, and its result goes out later.

The repeated call needs its own fix. In rare cases Claude calls the same tool again and doesn't use the late result. Since a second invoice batch would change something, make the tool safe to call twice. When a matching job is under way, return that job. When it's done, return its stored result. In neither case should the work start over.